# Rebuilding a Law Clinic's Workforce: The `ramp` Skill

A law school clinic is a setting where law students, supervised by clinical professors, give free legal help to people who cannot afford representation. "Claude for Law School Clinics", the legal-clinic plugin in Anthropic's GitHub repository anthropics/claude-for-legal, includes a skill named `ramp` for onboarding each semester's new students.

The skill states its own rationale. A clinic loses its entire workforce every semester and rebuilds from scratch. Before newcomers are useful, they have to learn procedures, case management, filing conventions and practice-area basics. Traditionally, the skill says, that takes weeks of reading PDFs and putting the same questions to the professor semester after semester.

The `ramp` skill answers this with a guided walkthrough of clinic procedures, the plugin's tools, and practice exercises that come before any real case. Its teaching material is what the professor uploaded during cold-start setup: the handbook, the filing guides and the local rules. Students are the audience. Professors do not run `/ramp`; their command is `/cold-start-interview`, which sets the clinic up.

The scripted opening divides the labor. It tells the student that "everything I generate is a starting point, not a final answer." Analysis belongs to the student, review belongs to the professor under the clinic's supervision style, and the tool takes on formatting and first drafts so that the student's hours go to the lawyering.

Teaching is meant to be interactive, and the skill instructs Claude to check understanding with questions instead of lecturing. Its sample question asks what to do when a client arrives with an eviction notice and also mentions being undocumented. The expected answer is that both issues are noted in intake, and that the immigration question may need a referral or a flag to the professor, depending on the clinic's scope.